**Collecting planning inputs that trickle in**

Material for a planning doc tends to show up piece by piece over weeks. A workable approach in Slack is to forward each message or idea to one dedicated channel on finding it, and to hold the request for a synthesis until the output is actually due. At that point a message like `@Claude go through everything posted in this channel this month and synthesize it into an outline for the planning doc.` produces the outline. Claude Tag users know this as keeping a capture channel.